Session endpoints in Anthropic's Compliance API, both local (sessions on users' machines and in add-ins) and remote (sessions in the cloud), have a maturity level that depends on the product. They are stable for Cowork, Claude Code, and Claude for Microsoft 365 sessions. Coverage is in beta for Claude Science, the Claude add-ins for Google Docs, Google Sheets, and Google Slides, Claude in Chrome, Claude Tag, and the new projects experience.